`1dff5fe4` is the key hash of the ECDSA key that currently signs checkpoints (signed commitments to a log's entries) for the Access Transparency transparency log, which is in beta on the Compliance API. Its algorithm is `ecdsa_p256_sha256`, and it has signed since 2026-08-17. The full SHA-256 fingerprint is `1dff5fe420d49743fe444a04fc17f818eea856699dec2ebbc24df15602c74a58`. The key hash is only the first 4 bytes of that fingerprint, a selector that matches the key to a signature line, and is not an identity.